A real-estate research assistant lets brokers fire off requests from their phones. One broker sends three tasks, realizes the address is wrong and types "nevermind". The app forwards the word as ordinary text, so it waits behind the other requests while the agent keeps working.

Claude Managed Agents processes user messages in order, which is why the text arrives late. The event meant for "stop", "nevermind" or "cancel" commands is `user.interrupt`. It jumps the queue ahead of any pending user messages and forces the session into `idle`. The app should detect those commands and send this event, shown with the TypeScript SDK's beta method:

```ts
await client.beta.sessions.events.send(sessionId, {
  events: [{ type: 'user.interrupt' }],
});
```

One exception applies: while the session is paused at its budget, the interrupt is accepted and ignored.